Reading a sibling organization's plugins and Compliance API data from one Enterprise Admin API key is possible when that key reaches all linked organizations of the Claude Enterprise parent. Compliance API reads then extend to every linked organization, while Plugins API reads extend to any that has access to that API. The scope behind both is `read:org_audit`, though newly created keys holding it stay within their own organization.